Several checks can share one Claude Code prompt hook when they are numbered and followed by a rule for denial, so that the LLM evaluating the hook has the whole list:

```
"Check: 1) condition1 2) condition2 3) condition3. Deny if any fail."
```

This form stands in for a bash `if` statement whose conditions are chained with `||`. The hook-development skill's migration guide, in the plugin-dev toolkit of anthropics/claude-plugins-official, labels the conversion "Multiple Conditions → Criteria List".